Open the key policy on the encryption key for your Sealed Safety Data bucket and you will find no entry for Anthropic and none for the IAM roles that Anthropic assumes. Your own AWS account administers the key. It has rotation on, covers a single region, and shares both account and region with the Amazon S3 bucket. These are the KMS key settings applied by the setup file for customer-owned storage, a beta feature of Enterprise Frontier Safeguards (EFS).